**Telling HTTP 400 failures apart when listing batches**

An HTTP 400 status from `GET /v1/messages/batches` does not by itself say which error occurred, since two List Message Batches error codes share that status. To distinguish them, read the response body at `error.details.error_code`. The value there can be `organization_on_hold` or `claude_code_key_creator_not_member`. Error handling should also cover the general HTTP errors, which every Claude API method is able to return.